**Q: I've run Nextflow for years and my install is old. From memory, the nextflow-development skill wants Nextflow 23.04 or newer and Java 11 or newer. Do I have that right?**

You do. The environment check step of the `nextflow-development` skill in Anthropic's Bio-Research plugin treats a Nextflow version below 23.04 and a Java version below 11 as problems to fix. For your older Nextflow, the fix is:

```bash
nextflow self-update
```

On a machine with no Nextflow, the skill's install command is:

```bash
curl -s https://get.nextflow.io | bash && mv nextflow ~/bin/
```

When Java is either missing or older than version 11, one command covers both cases:

```bash
sudo apt install openjdk-11-jdk
```